Overstated customer concentration figures, and a ranking in which one customer holds two places, are the result of using QuickBooks sales-by-customer rows as they come. The repeat affects customers with jobs or sub-customers beneath them, whose second entry is labeled "Total for" followed by the customer's name. This account of the error is given by business-pulse, the skill in Anthropic's Small Business plugin that prepares a pulse report for a business owner.